**Q: Starting a fresh project, and an older tutorial treats Claude Haiku 4.5 as the newest Haiku. Still true?**

Not anymore. Claude Haiku 5.5 is the current Haiku model, and Claude Haiku 4.5, released October 15, 2025, now has the status Active (legacy). The tutorial's model still works: Claude Haiku 4.5 remains available, and Anthropic will retire it not sooner than October 15, 2026. Anthropic does suggest considering a migration to Claude Haiku 5.5, so look at that model first for new work. The two differ in size limits: Claude Haiku 4.5 has a 200K-token context window and 64K max output, while Claude Haiku 5.5 has 1M and 128K. The migration guide explains what changes: https://platform.claude.com/docs/en/models/haiku-5-5/migration-guide